**Long skill descriptions get cut at 1536 characters**

When a skill's `description` and `when_to_use` text runs past `1536` characters, Claude Code by default truncates it in the list of skills shown to Claude every turn. A higher limit such as `2048` preserves more of a long description but spends extra context on each turn. A lower limit lets more skills fit within the listing's total budget, which `skillListingBudgetFraction` defines. The per-skill limit is `skillListingMaxDescChars`, a positive integer accepted in user, project, local and managed settings files.

```json
{ "skillListingMaxDescChars": 2048 }
```